A product designer at a tutoring company is writing the text that tutors see when the lesson scheduler cannot reach Zoom. Three failures need wording: a login that has lapsed, an action the tutor's access does not cover, and a burst of too many calls.

The partner-built Zoom plugin (repository anthropics/knowledge-work-plugins) supplies wording for all three in `getUserFriendlyError`, an example JavaScript function that turns Zoom's numeric error codes into readable sentences. The relevant entries of its `errorMap` object are:

```javascript
201: 'Your session has expired. Please sign in again.',
4700: 'Permission denied. Please contact your administrator.',
200: 'Too many requests. Please try again in a few moments.'
```

Each message ends with a next step. Code 201, an expired access token, asks the tutor to sign in again. Code 4700, which the plugin ties to a token missing scopes, sends them to an administrator. Code 200 asks them to wait and retry.